**Provisioning the Claude Desktop `.msix` fails with `0x80073CFF`. Do I need to turn on Developer Mode across the fleet?**

No, Windows Developer Mode isn't required for Claude Desktop on third-party (3P). Error `0x80073CFF` is the signal to check whether Windows policy lets trusted app packages install from outside the Microsoft Store, which the `.msix` package needs. Look at your security baseline for the setting **Allow all trusted apps to install**, whose policy name is `ApplicationManagement/AllowAllTrustedApps`. If the baseline configures it, set it to enabled. It's best to check this on Windows devices ahead of the rollout instead of waiting for the error to appear.